**Where the result of a background MCP call goes**

The agent is the recipient of a long MCP call's result in Claude Managed Agents, even when an MCP server has run that call in the background. Once the job ends, which can be as much as 24 hours after it started, the result goes back to the agent. Background jobs of this kind are MCP Tasks, a beta feature as of December 9, 2026.